**Comparison: `cold-start-interview` and `customize`**

Two commands in the law-student plugin of Anthropic's claude-for-legal repository shape a student's study profile, and they serve different stages.

`/law-student:cold-start-interview` is the first-run setup. It asks about the student's classes, bar jurisdiction and learning style, and it takes in study materials. `/law-student:customize` comes afterward, as a guided route to altering a single item without going through the interview again and without editing YAML by hand. The student may pass it an argument, either a section name or a description of what should change.

The order matters because `customize` depends on the interview's result. The skill directs Claude to start by reading this file:

```
~/.claude/plugins/config/claude-for-legal/law-student/CLAUDE.md
```

A missing file, or one where `[PLACEHOLDER]` values remain, means setup has not been run. In that case Claude is to send the user to `/law-student:cold-start-interview`, since `customize` only adjusts a profile that already exists.

The two commands also differ in scope. The interview covers the student as a whole, whereas `customize` presents a map of the profile and lets the student pick from it. That map has eight groups: student profile, current classes, learning style, outline preferences, bar prep, seed materials, study workflow and integrations. The last of these shows the status of document storage and any flashcard app, together with fallbacks.

A guardrail keeps `customize` from turning back into the interview, since Claude is told to make one change at a time. Because a single edit can clash with an existing setting, Claude is also told to flag any internal inconsistency, for instance a "summary-first" learning style alongside a "maximum pushback" Socratic setting.